An aircraft-restoration club wants a helper that reads decades of maintenance manuals in one request. The pile exceeds 200k tokens, so the developer has been splitting it into chunks and losing cross-references.

The 1M token context window on the Claude API fits, and its terms changed over time. On February 5, 2026 it reached Claude Opus 4.6 in beta, joining Claude Sonnet 4.5 and Claude Sonnet 4, with long context pricing applied to requests above 200k input tokens. Claude Sonnet 4.6 supported it in beta at its February 17, 2026 launch.

On March 13, 2026 it left beta for Claude Opus 4.6 and Claude Sonnet 4.6, at standard pricing with no beta header. The beta for Claude Sonnet 4.5 and Claude Sonnet 4 was scheduled to end on April 30, 2026, so the 4.6 models were the migration targets.